A product lead building an assistant for online shops has to choose among several language models. He wonders which tasks a company in the same line of work compared them on, since chat quality alone says little about handling orders.

Vambe, the Chilean startup that automates sales on WhatsApp and Instagram, tested multiple AI models during development. According to its Claude Platform case study, Claude consistently outperformed on the capabilities that mattered most for commercial automation: checking inventory databases, calculating pricing, booking appointments, updating CRMs (customer relationship management systems) and processing payments. The versions the case study names are Sonnet 3.5, which the team tried at launch, and Claude Opus 4.5, which its developers were using at the time. The comparison is Vambe's own testing on its own commercial tasks.